Marcus writes technical documentation and is setting up three helpers in Claude Code: one that should ask first, one that rewrites pages freely, and one that runs build commands. He needs to know how much freedom each can get.

Each helper is a custom subagent, and its `permissionMode` frontmatter field sets this:

- `default` is Manual mode and prompts for permission.
- `acceptEdits` auto-accepts file edits and common filesystem commands for paths in the working directory or `additionalDirectories`.
- `auto` has a background classifier review commands and protected-directory writes.
- `bypassPermissions` skips permission prompts, but a subagent runs in it only when the main conversation does.

Marcus picks `default`, `acceptEdits` and `auto`. These values apply when his main conversation is in `default` or `dontAsk` mode, and `auto` additionally needs auto mode to be available to that subagent.